An unprompted reply from Claude in a Slack group DM is expected behavior. Messages posted at the top level are read by Claude even when nobody mentions it, and Claude chooses which of them to answer. Writing `@Claude` at the top level produces an answer in a thread beneath your message, and follow-ups in a thread started that way get through without repeating the mention. These are the reply rules of Claude Tag in group DMs.